The tumblr-campaign-announcement skill comes with "Tumblr Posts Skills - Automations.app", a plugin of 14 Agent Skills that can be added to Claude from the Claude marketplace. Its listed purpose is writing four kinds of Tumblr-native content: launch posts, product announcements, creator drops and commercial offers. The listing specifies that the commercial offers it writes are clearly disclosed.